**Q: Claude Fable 5.2 refuses my `computer_20251124` tool. Is this a quirk of one cloud? Could I dodge it by going to the first-party Claude API?**

Moving to the Claude API won't help. Claude Fable 5.2 and Claude Mythos 5.2 reject the `computer_20251124` version of the computer use tool on every platform except Amazon Bedrock. That covers the first-party Claude API and Claude Models on Google Cloud (Anthropic managed), among others, so the rejection isn't specific to a single cloud.

Amazon Bedrock is the lone exception for these two models, which means code that worked there can fail once ported elsewhere. On Claude Models on Google Cloud (Anthropic managed), replace `computer_20251124` with `computer_toolset_20260801`.